`workspace_role = "workspace_developer"` is how the Anthropic Terraform provider gives a service account the developer role in a Claude API workspace. It is set on `anthropic_workspace_service_account`, alongside `workspace_id` and `service_account_id`. The value uses an underscore, unlike the federation rule scope `oauth_scope = "workspace:developer"`, which uses a colon.

```hcl
resource "anthropic_workspace_service_account" "ci" {
  workspace_id       = anthropic_workspace.research.id
  service_account_id = anthropic_service_account.ci.id
  workspace_role     = "workspace_developer"
}
```